**Q: What are my options for authenticating when I call Claude through Microsoft Azure AI Foundry from TypeScript?**

With the Anthropic SDK for Microsoft Foundry (`@anthropic-ai/foundry-sdk`), the `AnthropicFoundry` client can authenticate with an API key, which you supply through the `apiKey` option. Instead of an API key, it can use Azure AD (Microsoft Entra) authentication, which you supply through the `azureADTokenProvider` option.

```ts
// API key
new AnthropicFoundry({
  apiKey: process.env.ANTHROPIC_FOUNDRY_API_KEY,
  resource: 'example-resource',
});

// Azure AD (Microsoft Entra)
new AnthropicFoundry({
  azureADTokenProvider,
  resource: 'example-resource',
});
```

In the second form, `azureADTokenProvider` is the token provider returned by `getBearerTokenProvider` from the `@azure/identity` package. Azure AD authentication is offered for enhanced security. Both forms include `resource`, the name of your Foundry resource.